`"strict": true` is present on tool definitions that the Claude API's Java SDK generates for its beta tool runner, and it marks them for strict tool use. For the input class `CalculateSum`, whose annotated public fields `a` and `b` are `double` values, the generated `input_schema` types both as `number`, lists both in `required` and sets `"additionalProperties": false`.

```json
{
  "name": "calculate_sum",
  "description": "Add two numbers together",
  "input_schema": {
    "type": "object",
    "properties": {
      "a": { "description": "First number", "type": "number" },
      "b": { "description": "Second number", "type": "number" }
    },
    "required": ["a", "b"],
    "additionalProperties": false
  },
  "strict": true
}
```